Every time Colin asks Claude Code to run his JavaScript test suite, `jest` hangs, and some runs fail outright. He has started copying the command into a separate terminal and pasting the results back into the conversation, which breaks his flow.

Colin has Bash sandboxing on, the Claude Code feature that runs Claude's shell commands in a sandbox limiting where they can write and which websites or servers they can reach. The trouble comes from `watchman`, which is incompatible with the sandbox. When `jest` hangs or fails there, the fix is to run it without `watchman`:

```
jest --no-watchman
```

Colin can tell Claude to use that command in place of plain `jest` when it runs the tests.